A mobile game studio's build script announces "quest dialogue ready" too early: minutes later, Claude is still rewriting lines. The TypeScript script exits its event loop the first time a grading result appears.

The dialogue is produced as an outcome in Claude Managed Agents (beta), where a separate grader scores each iteration against a rubric and emits `span.outcome_evaluation_end`. That event alone doesn't mean the work is over. When its `result` is `needs_revision`, the agent begins another iteration and the session keeps running.

The loop that drains the event stream should use the same idle gate as any other session:

```typescript
if (
  event.type === 'session.status_idle' &&
  event.stop_reason?.type !== 'requires_action'
) {
  break;
}
```

The second condition matters because `requires_action` signals a session waiting on the client, which is no reason to stop reading. Evaluation events remain useful for logging progress and recording the final result.